**Our Claude API bill jumped and we have a dozen keys. How do I see which one is spending, and which ones nobody uses anymore?**

The Claude Developer Console covers both questions, thanks to changes made on December 4, 2024. On the Usage page and the Cost page, you can group by API key, which shows how consumption and spend divide among your keys.

The API keys page has two columns that help as well: **Cost** and **Last used at**. You can sort that page by any column. Sort by **Cost** to bring the most expensive key into view, and sort by **Last used at** to find keys that have sat idle the longest.